**`apiKeyHelper`, `statusLine` and `otelHeadersHelper` in Claude Code server-managed settings**

`apiKeyHelper`, `statusLine` and `otelHeadersHelper` are examples of shell command settings, meaning settings that execute shell commands. When an organization delivers them through server-managed settings (configuration Claude Code fetches from Anthropic's servers on Teams and Enterprise plans), they need the user's consent in sessions where Claude Code shows its security approval dialog. The same holds for every hook definition and for some custom `env` variables, such as proxy and base-URL variables. If the user says no, Claude Code exits.